**How to set up and start Claude for Google Workspace**

Claude for Google Workspace is Anthropic's beta add-on for using Claude in Google Docs, Sheets and Slides. These steps go from installation to a first working session.

1. **Get the add-on installed.** There are two routes. You can install Claude yourself from the Google Workspace Marketplace, or your Google Workspace admin can deploy it from the Google Admin console, either to the whole domain or to selected groups. Workspace admins can control who installs it.

2. **Open Claude in a file.** After installation, open a document, spreadsheet or presentation. Choose Extensions, then Claude, then Open Claude.

3. **Add reference material.** If your work depends on another file, drop it into the sidebar. The sidebar takes a PDF, a CSV or an Office file, and Claude reads it alongside the file you have open.

4. **Bring in your other tools.** Connectors are the feature that pulls context from your other tools into the sidebar. Turn on the ones that your work needs.

5. **State your preferences.** Tell Claude how you build a model or how you draft a memo. According to Anthropic, Claude works that way the next time.

Further guidance is in the Help Center article Use Claude for Google Workspace, and your Anthropic account team is another point of contact.